An engineering manager doubts that rewording a prompt can move an API bill. Her analyst proposes replacing "write a full report" with a strict one-line format, and she asks for measured numbers first.

The Claude Cookbook guide on cost optimization for the Claude API, published in August 2026, ran that comparison on an auto-insurance claim with its default Opus model. Both calls used `max_tokens=4096` and the same system prompt. The open-ended request for a detailed adjudication memo generated 4,096 output tokens and cost $0.1585. The request that specified a one-line shape (decision, amount and a reason of 20 words or fewer, plus an example line) generated 61 output tokens and cost $0.0580, which was 63% cheaper. Input size barely changed, at 11,218 and 11,294 tokens.

Her analyst can repeat the test on their own task by holding `max_tokens` and the system prompt fixed and changing only the user message.